**Questions and answers about the AI-Firstify plugin**

**Which plugin in the Claude plugin marketplace is based on the TechWolf AI-First Bootcamp?**
AI-Firstify is. Its marketplace description on claude.com names the TechWolf AI-First Bootcamp as the origin of the design principles and design patterns that the plugin is based on.

**How many principles and patterns are involved?**
According to the listing, there are 9 design principles and 7 design patterns. The larger number belongs to the principles and the smaller to the patterns, and both sets are attributed to the same bootcamp.

**What kind of tool is AI-Firstify said to be?**
The listing calls it an "AI-first project auditor and re-engineer." By that wording it is presented both as a tool that audits projects and as one that re-engineers them.

**Whose account of the plugin is this?**
The characterization comes from the plugin's own entry in the Claude plugin marketplace. That description states how many principles and patterns there are but does not spell them out.

**Where can the listing be found?**
It is on claude.com under the marketplace's plugins path, at https://claude.com/marketplace/plugins/ai-firstify. The page also offers a "View source" link under the label "Plugin source."